**Code and judgment in morning-plant-pulse: a comparison**

In the Claude for Manufacturing plugin, the `morning-plant-pulse` skill splits the morning production report between a bundled compute engine, `pulse_compute.py`, and Claude.

| | Compute engine | Claude, as the skill instructs |
|---|---|---|
| Numbers | It computes them and writes `figures.csv`, one row per number with its filter. | Claude quotes `figures.csv` and never recomputes, retypes or rounds a number. |
| Page | It writes `pulse_model.json`, everything the page shows, already computed. | Claude builds the page from that file and chooses the wording. |
| Day records | It writes `day_records.json`, one record per covered day. | Claude stores the record with the dashboard. |
| Decisions | It applies the exception rules. | Claude judges which exceptions are significant, the reschedule move and the publish. |

The computed side begins with a join of last night's planning, production and maintenance exports, with mismatched keys flagged by class. From the joined data come output against plan, OEE (overall equipment effectiveness) with its three components kept apart, downtime ranked by minutes and again by frequency, losses priced in dollars, and the exceptions needing a decision today.

History has its own rule. One record per production day, keyed `<site>_<YYYY-MM-DD>`, sits in the dashboard's `pulse_days` collection, and running the same day again overwrites it on the same dashboard. Week-over-week movers must come from these stored records. A prior page is never used for them.

Claude's freedom over wording has a limit where lockout is concerned. A lockout line is an instruction and not a status, so the skill tells Claude to write "lock it out". It forbids "it is locked out" and "keep it locked out" unless a person or a record says that it is. Even with such confirmation, the lockout lines remain on the page.